Twice a year, the research operations manager at a biotech firm emails every team lead to ask who is actually using Claude for scientific work, then pastes the replies into a spreadsheet. The answers arrive late and rarely agree.

He can drop the survey, because Claude Science adoption and usage can be tracked directly in two places. The first is Analytics, which opens from the user menu in Claude and has a Claude Science tab for adoption and session metrics. The second is the Claude Enterprise Admin API, which returns Claude Science usage alongside the organization's other products and suits a script that feeds his spreadsheet. The Admin API is limited to Enterprise plans, so if his firm is on another plan, he would rely on Analytics.